**Q: Lead is in `dontAsk` mode in Claude Code. New teammates inherit `dontAsk` like any other mode, correct?**

No, `dontAsk` is the exception. In Claude Code's experimental agent teams (enabled with `CLAUDE_CODE_EXPERIMENTAL_AGENT_TEAMS=1`), a new teammate normally starts with the permission mode of the lead, the session that spawns and coordinates teammates. When the lead is in `dontAsk` mode, the teammate starts in Manual mode instead. There is a version condition for split-pane teammates, which run in their own panes: when the lead is in Manual or `dontAsk` mode, having such a teammate start in Manual mode requires Claude Code v2.1.317 or later.